`stopShareCapture()` ends screen share capture in the Windows Meeting SDK example that comes with the partner-built Zoom plugin in Anthropic's knowledge-work-plugins repository. It makes two calls, each guarded by a null check. The first is `unSubscribe()` on the `IZoomSDKRenderer`, and the second is `disableFileOutput()` on the share renderer delegate, the object that receives frames and can write them to a file.

```cpp
void stopShareCapture() {
    if (g_shareRenderer) {
        g_shareRenderer->unSubscribe();
        std::cout << "Unsubscribed from share" << std::endl;
    }

    if (g_shareDelegate) {
        g_shareDelegate->disableFileOutput();
    }
}
```